**Changing theme, editor mode or verbose output in Claude Code**

Personal preferences such as the theme, the editor mode and verbose output can be changed from within a Claude Code terminal session, with no JSON to edit. They appear on the **Config** tab that you reach by running `/config`. That tab covers only a small selection of options, so a settings key may be missing from it. If you already know the option and its value, skip the menu and type both in `key=value` form. Turning on verbose output looks like this:

```
/config verbose=true
```